Support teams were spending enormous amounts of time on questions they had already answered before. One company that noticed this pattern while scaling was Tidio, according to Anthropic's customer story. A live chat solution was its starting point when it was founded in 2015, and from there Tidio grew into a customer service platform with e-commerce as its focus.